**Q: Where does quote-build get machine hours from, and what if we have neither routings nor job actuals?**

The quote-build skill in the Claude for Manufacturing plugin takes machine hours per operation from a labelled ladder. Its sources, in order, are the current routing, actuals from closed jobs, the confirmed design (rung 3) and first principles (rung 4). With routings and actuals both missing, the top of the ladder is gone and it starts at rung 3. If there is also no confirmed geometry estimate, the estimate that rung 3 relies on, it starts at rung 4. The skill names both missing tabs, routings and actuals, so the reason for the lower starting rung is stated.